Drafting the wording has stalled a developer whose event-ticketing agent needs an occasional prompt to report in. Her attempts run to whole paragraphs about tone and format.

Anthropic's example for reminding a quiet Claude agent uses one sentence: "The user hasn't heard from you in a while: say in a few words what you're doing, then continue." It states the situation, asks for a short update, and tells Claude to carry on working.

The sentence is sent on the Claude API as a turn-scoped system message, an instruction that lasts until the next user message. In Python, with `mid-conversation-system-clear-at-2026-08-21` among the request's `betas`:

```python
messages.append({
    "role": "system",
    "content": (
        "The user hasn't heard from you in a while: "
        "say in a few words what you're doing, then continue."
    ),
    "clear_at": "next_user_message",
})
```

That example sends it after five silent steps, and no more than three times while the turn stays quiet.